Dmitri maintains the build machines at a game studio. The team wants Claude's pull request fixes to be built and tested on those machines, and he has a habit of installing a tool once and leaving its version alone for a year.

PR Steward, the feature that pushes commits for review feedback and attempts to fix failing checks and merge conflicts, can run in a self-hosted environment. Its runners need Claude Code v2.1.317 or later. That floor rises: from February 16, 2027, runners need Claude Code v2.1.345 or later to run PR Steward, so Dmitri should update his runners for auto mode before that date.

Leaving the version frozen risks falling below what PR Steward requires. Upgrading the runners as new Claude Code releases come out keeps them at or above PR Steward's minimum version.